**Sharing a customized /performance-review skill**

Once a manager customizes `/performance-review`, the Human Resources plugin's skill in Claude Cowork, it carries that manager's career framework, evidence sources and tone. The customized skill can be shared with teammates. With it, every manager in the org drafts reviews against the same ladder, and calibration compares like with like across their reports.